**I'm building a Zoom Phone integration with Claude. Is there a lookup somewhere that tells me which OAuth scope each API call needs?**

The Zoom plugin, a partner-built plugin in the anthropics/knowledge-work-plugins repository, includes one. The file is `skills/oauth/references/granular-scopes.md`, and it consists of tables that pair each Zoom API endpoint with its granular OAuth scopes, strings such as `phone:read:call_log:admin`. The file cites Zoom's developer documentation page on granular OAuth scopes (`https://developers.zoom.us/docs/integrations/oauth-scopes-granular/`) as where its content comes from. For Zoom Phone, its tables cover groups of endpoints that include Call Logs, Call Queues and Carrier Reseller, so you can find an endpoint by name and read its scopes beside it.